# Pinning the Claude pane in Outlook

Claude for Outlook is an add-in that places Claude in a pane beside your mail. It is generally available on Pro, Max, Team, and Enterprise plans, and through a third-party platform connection, but not on the Free plan. Because Outlook hosts the pane, Outlook decides when it closes. An unpinned pane can be closed or reloaded as soon as you select a different email, and Claude stops at that moment. The remedy is the pin icon at the top of the pane. Select it before you send a request, and the pane stays open as you move from message to message, so Claude can keep working.

Two controls share the word "pin". The icon at the top of the pane holds the pane open. The Pin command under More apps does something smaller: it keeps the Claude button visible on the ribbon and the action bar, and it has no effect on whether the pane survives a change of email.

Microsoft states that pane pinning exists in Outlook on the web, in both new and classic Outlook on Windows, and in Outlook on Mac. It does not exist in Outlook.com, and it is unavailable for appointments and meetings. Where no pin appears, remain on the same email or event until Claude has finished.

A pinned pane brings one risk of its own. Claude may act on whichever email you switch to while it is working. When a request concerns a single message, such as summarizing one thread, either stay on that message until the work is done or confirm afterward that the result describes the email you had in mind.